A single function handles every edit in a farm-equipment dealer's homemade dashboard for Claude's network rules in Slack. It sends only whichever field changed. Now the team wants an on/off toggle that turns a permitted supplier host into a refused one and back again.

Each rule is a domain entry in a Claude Tag Bundle, and its action is either allow or block. The Claude Tag API (beta, Claude Enterprise organizations only, beta header `experimental-claude-tag-2026-10-21`) treats the two kinds of update differently. An update that only changes which requests the entry matches, such as adding a method, can leave out other fields, and they keep their values. Switching an entry between allow and block requires more fields than that.

The toggle therefore should not reuse the minimal request. The developer should build it separately, after checking the Claude Tag domain fields and rules reference for what a switch needs.